# Post-incident review: a language-tutoring bot whose answers slipped in long lessons

**What happened.** A tutoring application built on the Claude API resent each lesson's full history with every request. Late in long lessons the replies became weaker, and the longest lessons came close to the limit of the context window.

**Cause.** Nothing in the application bounded the history. Response quality degrades as a conversation grows, so a lesson can suffer while it still fits in the window.

**Options reviewed.**

1. *Context editing.* This Claude API feature clears old tool results or old thinking blocks by rule and produces no summary. The tutor's history is almost entirely student and tutor dialogue, and the substance of that dialogue has to carry forward. Clearing by rule did not address it.
2. *Compaction.* Here the older turns give way to a summary. Claude writes that summary on the server, which means the team has no summarization code to build. The active context, meaning the material Claude works from on each request, stays small, and the lesson stays inside the context window.

**Which kind of compaction.** The API offers compaction on demand, where the application asks for the summary, and compaction at a token threshold, where the API acts once input tokens reach a set trigger. Both are in beta. Compaction on demand covers more of the common use cases, and it is the recommended starting point and the one to use wherever it is available.

**Action items.**

- Confirm that compaction on demand is available on the platform that the tutor runs on.
- Add it to the lesson loop.
- Revisit context editing if the tutor later gains tools whose old results pile up.